**We already push `CLAUDE_STREAM_IDLE_TIMEOUT_MS` through Claude Code's managed settings. Surely that still governs sessions launched from Claude Desktop, even with the app's own timeout configured?**

Not while the app's key is set. In Claude Desktop on third-party (3P), `inferenceStreamIdleTimeoutSec` takes priority over `CLAUDE_STREAM_IDLE_TIMEOUT_MS` in Claude Code's managed settings for sessions that the app starts. If both are configured, those sessions follow the Claude Desktop value.

`inferenceStreamIdleTimeoutSec` is the gateway-provider setting for the extra seconds to wait for model output on a stream that sends only keep-alive pings. It accepts 300 to 1,800 seconds and exists since version 1.44121.1. The priority covers only app-started sessions, and it holds only while the key is set.